Late indexing can silently remove records from an export of the Claude Platform Compliance API Activity Feed. The feed's usual indexing lag is 1 minute, but events recording Anthropic's human access or content preservation do not follow it. They usually show up soon after their `created_at` time, yet can take as long as 2 business days. If each polling window reaches back at least 2 business days into the previous one, late arrivals are still collected. Apply this overlap to Access Transparency's `anthropic_access` and `cmek_preserve` types.